**The personal connector prompt in Claude Tag**

The personal connector prompt appears before Claude Tag uses the connectors from your own Claude account in a channel. Only you can see it. It offers three choices:

- **Allow:** Claude posts directly, after a check that holds sensitive-looking responses for your review; the check can miss things.
- **Allow with review:** Claude shows you every response to approve before it posts.
- **Don't allow:** Claude does not use your connectors for this request.